Once a lawyer's demand-letter intake has been saved, the next thing they need is the command that starts the draft. In the litigation-legal plugin of Anthropic's claude-for-legal GitHub repository, that command is `/litigation-legal:demand-draft [slug]`, where the slug identifies the particular demand. Claude delivers it in the handoff line "Intake saved. When ready: `/litigation-legal:demand-draft [slug]`", which points the user to the separate `demand-draft` skill. The instruction to give this handoff is written into the `demand-intake` skill.